Research, organization and structure are what the privacy-legal plugin claims to do well, while licensed legal judgment on a particular situation is something it says no tool can provide. The plugin's notice for non-lawyers is presented as a statement of that distinction rather than as a disclaimer, and it argues that paying for a few hours of a lawyer's time at the right moment usually costs less than the mistake would. The wording appears in `cold-start-interview`, the plugin's setup skill in Anthropic's claude-for-legal repository.